Priya, a solutions architect at a logistics firm, has been asked to list what an agent built on Claude in her company's Azure setup could use besides its prompt. She also needs a way to tell whether her team has configured things properly.

The webinar "Claude in Microsoft Foundry: Tool Integrations in Practice" on claude.com covers both questions. It explains how five tools work on Claude in Microsoft Foundry hosted on Azure:

- tool search, which lets an agent pick the right tool
- the MCP connector, through which an agent calls an external tool
- web search, for searching the web
- web fetch
- structured outputs, which shape the result that is returned

Alongside how each one works, the session covers how to confirm that a setup is correct, which is the check Priya's team needs.